**Listing users and roles through the Compliance API, and there's no `last_id` to feed back. How do these paginate? And what about files?**

They use page tokens instead of cursors. Take `next_page` from the response and send it as the `page` parameter on the following request, stopping when `has_more` is `false`. This scheme covers organizations, projects, project attachments, users, roles, role permissions, groups, and group members. Sort order for these is endpoint-specific, so don't assume the newest-first order that activities use.

Files are different again: the Compliance API doesn't paginate them at all, and you retrieve each one individually by its ID. Project attachments, by contrast, do paginate with `page` and `next_page`.